**One record shape from diagnosis to report**

Getting a machine diagnosis into tomorrow's production report means passing a downtime record from one skill to another. In the Claude for Manufacturing plugin, that record crosses without any conversion: what `breakdown-diagnosis` produces is already in the exact form that `daily-production-report` reads. The contract file `../../shared/contracts/downtime-record.md` sets out that form. The skill that links the two and imposes the rule is breakdown-to-next-report, which treats this single handoff as the whole risk of the chain.